Some entries in the Compliance API Activity Feed are returned with a `null` `organization_id`, but records of consent being given or withdrawn are never among them. The feed hands back such a record only when it is tied to an organization through `organization_id`, no matter when it was recorded. A handler can therefore expect that field to be populated on the two consent types, `user_consent_recorded` and `user_consent_revoked`.